An IT administrator wants an assistant to pull up staff accounts, and his tool naturally produces a list of people. He needs to describe that list's shape without inventing a container around it.

SEP-2106, a Model Context Protocol (MCP) proposal created on 2026-01-06 and now Final, lets a tool's `outputSchema` (the schema for its result) be an array. Its `list_users` example shows how:

```json
{
  "name": "list_users",
  "description": "List all users in the system",
  "inputSchema": {
    "type": "object",
    "properties": {
      "limit": { "type": "integer", "minimum": 1, "maximum": 100 }
    }
  },
  "outputSchema": {
    "type": "array",
    "items": {
      "type": "object",
      "properties": {
        "id": { "type": "string" },
        "name": { "type": "string" },
        "email": { "type": "string", "format": "email" }
      },
      "required": ["id", "name"]
    }
  }
}
```

The `inputSchema`, which describes arguments, stays `"type": "object"` because tool arguments are always objects. Each returned user needs an `id` and a `name`, while `email` is optional. Since pre-SEP clients may reject an array result, his server MUST also emit a `TextContent` block with the serialized JSON.